SEP-1319, a Final proposal for the Model Context Protocol (MCP) created on 2025-08-08, introduced one core principle. Every data structure that an RPC method uses as its parameters (`params`) or as its result (`result`) should be defined as a standalone, named schema. The definitions of the RPC methods then hold references to those schemas. `CallToolRequestParams`, the named schema for the parameters of `tools/call`, is the proposal's example.